**`enforceConsoleSignInOrgList` and API keys from older sign-ins**

Setting `enforceConsoleSignInOrgList` to `true` in a Claude Desktop managed profile (version 5.11492.0 or later) limits Claude Console sign-in to listed organizations, and it also ends the use of older sign-in keys. Claude Desktop versions before 3.1623.0 created a personal API key in the Console organization at sign-in. A device that still uses such a key stops using it, and its user has to sign in again. Tell users about this before you set the key.